When the customer-managed encryption key configured for a region of a Google Cloud project changes, the Claude Compliance API describes the change with the IDs of the External Keys involved. The old key's ID goes in `previous_value` and the new key's ID in `current_value`, with either one absent if the region had or has no value. This change appears as an `updates` entry of type `"cmek_external_key_id"` inside a `platform_google_managed_project_data_controls_updated` activity from `GET /v1/compliance/activities`.